**Q: Does a Claude Cowork project always have to start blank? My files are already organized on my laptop.**

Starting blank is only one of three options, and the choice depends on where your materials already live.

- **From scratch:** the project starts empty, and you add instructions and context as you go.
- **From an existing folder on your computer:** you point the project at a folder you already work out of, and it becomes the project's working directory.
- **From an existing project:** if you've built up a project in your conversations with Claude, you start from it, and its instructions and knowledge carry over.

With files already organized on your laptop, the folder option is the match.